# Self-check: the Usage and Cost Analytics API across organization types

These exercises concern the beta endpoints `/v1/organizations/analytics/usage` and `/v1/organizations/analytics/cost`.

**1. An engineer on Claude Platform on AWS wants spend per Claude Managed Agents session. Will `session_id` help?**
No. On that platform `session_id`, `agent_id`, `environment_id` and `deployment_id` are `null` on all rows, as are `user_profile_id`, `claude_tag_category` and `claude_tag_user_id`.

**2. On Claude Models on Google Cloud (Anthropic managed), a job holds `usageAnalytics.list`. Is that enough for `/cost`?**
That permission covers `/usage`; `/cost` requires `costAnalytics.list`. Both calls go through the organization-level base URL with Google Cloud credentials, not an Admin API key.

**3. A Claude Enterprise organization ports a job from `/v1/organizations/usage_report/messages` and sees larger totals. Is this a bug?**
Not necessarily. The old endpoint omitted usage from products such as Cowork, text chats in Claude, and Claude Code in the terminal, and the new API counts it. That endpoint and `/v1/organizations/cost_report` are unavailable to Claude Enterprise organizations. The ported job, using its Analytics API key, should also expect `null` for `workspace_id` and `api_key_id`.

**4. Complete this Python SDK call so that it returns October 2026 cost per child organization (an organization linked under a parent).**

```python
client = anthropic.Anthropic()
rows = client.beta.organization.analytics.cost.list(
    starting_at="2026-10-01T00:00:00Z",
    ending_at="2026-11-01T00:00:00Z",
    group_by=[...],
    limit=100,
)
```

Use `group_by=["organization_id"]` with a `read:analytics` key created at the parent level. Each row gives the child in `row.group.organization_id` and the cost in `row.cost.amount`, a value in cents.